An airline lounge's menu-translation tool uses Claude Models on Google Cloud (Anthropic managed). A new teammate reads about registering Google as a trusted issuer with Anthropic and opens a ticket to do it, worried that a step was skipped.

The ticket can be closed. What the teammate found is Workload Identity Federation with Google Cloud, a setup for workloads that call the Claude API: it registers the issuer `https://accounts.google.com` with Anthropic, binds a Google service account to an Anthropic service account, and exchanges a Google identity token for a short-lived Claude API access token. Claude Models on Google Cloud (Anthropic managed) does not need that setup. There, the tool authenticates with Google Cloud credentials instead. What decides the matter is which offering the code calls, and for this tool no federation issuer or federation rule has to be created.